Someone extending an escape-room booking bot has a shared HTTP helper for Anthropic calls. It now has to make two lookups after a bucket alert: one for the bucket's state, one for the workspaces that depend on it. What should the helper send?

The alert is a customer-owned storage event from organization webhooks, a beta feature on the Claude API. Both follow-up requests, getting the bucket and listing workspaces, need the `anthropic-beta: efs-2026-10-01` header. The bucket request takes the event's `data.id`, which starts with `estrg_`, in its path:

```http
GET /v1/organizations/external_storage/estrg_01SDCCSbTxrXDpWc1phhtcfK
anthropic-beta: efs-2026-10-01
```

Authenticate it with an Admin API key or an access token that has the `org:admin` scope. The path says `external_storage` because the Admin API calls such a bucket External Storage. Make the request after returning `2xx` for the event.